A junior developer at a recipe app is writing a script that edits a customer's record in the Claude API. His database calls the customer `user_12345`, and he is about to paste that value at the end of the request URL.

The Update User Profile endpoint of the Claude API, `POST /v1/user_profiles/{user_profile_id}`, expects a different value there. Its `user_profile_id` path parameter is a string holding the ID of the user profile, the record of an entity that the platform serves through the API. These IDs have the form `uprof_...`, for example `uprof_011CZkZCu8hGbp5mYRQgUmz9`. The correct request line looks like this:

```
POST /v1/user_profiles/uprof_011CZkZCu8hGbp5mYRQgUmz9
```

In the endpoint's example response, `user_12345` is the value of `reference_id` inside `external_user_details`, while the `uprof_` value is the profile's `id`. His script needs the `id`.